An HTTP 400 after trying to take a service account out of a workspace is the response the Claude API gives when the target workspace is archived, so the workspace's archived state is worth checking. A membership that was removed earlier does not explain a 400, since that situation yields 200. The rule applies to `DELETE /v1/organizations/service_accounts/{service_account_id}/workspaces/{workspace_id}`, the Remove Workspace From Service Account endpoint.